Source attribution tiering is the citation rule in the launch-review skill of Anthropic's product-legal plugin, found in the claude-for-legal repository. It tells Claude to tag every citation in a review with its source. Citations drawn from model knowledge go into one of three tiers, `[settled]`, `[verify]` or `[verify-pinpoint]`, in place of a single blanket "verify" tag. The skill's stated reason is that tiering surfaces the real verification work. It also instructs that the tags never be stripped or collapsed.